A developer building a recipe-suggestion app runs her backend in one AWS region and keeps guessing which Claude model strings will work there. Some calls succeed, others fail, and she has started a spreadsheet of trial results.

The AWS CLI can answer the question directly. On Amazon Bedrock's `bedrock-runtime` endpoint, Claude is called with an inference profile ID, which is a routing prefix, a period and the base model ID, as in `global.anthropic.claude-opus-5-6`. This command prints the inference profile IDs that are callable from a given region:

```bash
aws bedrock list-inference-profiles --region us-west-2
```

She swaps `us-west-2` for the region where her backend runs. The result is specific to that region, so the `--region` value has to match the place she calls from.